**Q: I'd assume most people using a web services company like Hostinger already know how to code or design. Is that so?**

That assumption doesn't match what Anthropic's case study on Hostinger reports. At least half of Hostinger's customer base consists of business owners and creators who are experts in their own fields but lack coding skills, design expertise, and/or technical knowledge. The gap had a visible cost. Before the company launched Hostinger Horizons, its Claude-powered website and app builder, many of these new users were abandoning their projects out of frustration. They left before finishing or launching the website or app they had come to build.